"Why not point the gateway at the agent server itself?" asked a developer at a bike-sharing service. The gateway needed somewhere to download the public keys that verify tokens signed by the company's self-hosted Claude Managed Agents server.

That location is the issuer URL of agent identity, the feature in which the server signs a short-lived token naming each agent. The operator publishes public keys at the issuer URL, and receivers (MCP servers or gateways) fetch them from it. The Managed Agents server's own address is the wrong choice, because the server doesn't serve the keys at the paths that receivers fetch. A static web host works.

The URL must use `https://`, have no path and no trailing slash, and sit on a hostname that the company can keep. So `https://agents.example.com` qualifies, while `https://agents.example.com/` and `https://agents.example.com/keys` don't.